A youth football coach has the season's match reports, full of players' names, and wants Claude to help condense them into a newsletter. She has installed a plugin that swaps names for placeholders, but she is unsure what kind of request it is meant for.

Her plugin is Deid, made by roselabs, and the relevant part is its lowercase deid component, which works on a document holding personal information through the Deid application on a Mac. Its description names occasions for using it. One is when the user asks to work on the document open in Deid, so she can open the reports in that application and ask Claude to work on that document. Another is when the user asks to de-identify a file before working on it, meaning to have names and other personal information replaced with placeholders first. Her request can take either form.